**Tasklet launched in 2022, correct?**

No. The year 2022 is when the team started building Shortwave, the AI-powered email client that Tasklet later grew out of. According to Anthropic's case study on Tasklet, the team began writing Tasklet from scratch in June 2025. It had its first paying customers by July 2025, and by October 2025 it had launched publicly. So paying customers came before the public launch of Tasklet, an automation product in which Claude-powered agents run in the cloud.